**Valid values for `toolChoice.mode` in MCP sampling?**

Three, as defined by the Model Context Protocol proposal SEP-1577 (created 2025-09-30): `"auto"`, `"required"` and `"none"`. The `toolChoice` param belongs to the `sampling/createMessage` request, which a server sends to obtain a completion through the client, and its type is:

```typescript
interface ToolChoice {
  mode?: "auto" | "required" | "none";
}
```

The proposal's stated reason for these modes was to allow the common structured-outputs use case. Setting `toolChoice` only works when the client has the `sampling.tools` capability, and without it the request must fail with an error. Since SEP-1577 doesn't reflect protocol changes made after it was finalized, verify the values in the current MCP specification.